A freelance developer, Noor, is drafting extra security checks for a client's automated code review. Her first bullet is "SQL injection", and she stops to ask whether the tool looks for that already.

It does. The default scan of the Claude Code Security Reviewer Action, a GitHub Action that uses Claude to find vulnerabilities in code changes, already includes five categories:

- Input Validation (SQL injection, command injection, XXE, etc.)
- Authentication & Authorization
- Crypto & Secrets Management
- Injection & Code Execution
- Data Exposure

Custom categories, supplied in a text file through the `custom-security-scan-instructions` input, should complement these five and should not duplicate them. All default categories are still checked when a custom file is present, so repeating one is redundant. Noor deletes the SQL injection bullet and keeps the file for concerns the defaults leave out, such as checks tied to the client's own technology stack.